**Q: Hi all! First week with the Claude API. I'm pulling contact details out of sales emails, and I'd like the fields to line up like my spreadsheet columns. Is field ordering even something Anthropic addresses, or do I just experiment?**

It is addressed, under the term "property order." Structured outputs, the Claude API feature that makes a response follow a JSON schema passed in `output_config.format`, come with a set of schema rules, and property order is one of their topics, next to supported JSON Schema features, complexity limits, and schema compilation. Read those rules before your spreadsheet export depends on a particular sequence. You can also parse the JSON and fill each column by key. With the Ruby SDK, given a `response` from `client.messages.create`:

```ruby
text = response.content.find { it.type == :text }.text
contact = JSON.parse(text)
row = [contact["name"], contact["email"]]
```